Request timeouts in the Model Context Protocol (MCP), specification version 2026-07-28, are something implementations SHOULD establish for every request they send. Their purpose is to prevent hung connections and resource exhaustion. Once the timeout period passes with neither a success response nor an error response, the sender SHOULD cancel the request and stop waiting. On Streamable HTTP this means closing the request's response stream. On stdio it means sending `notifications/cancelled` with the request ID.